The text that appears for a Claude Code slash command in `/help` output tells users what that command does, and roughly 60 characters is the recommended ceiling for it to display there. An author who supplies nothing gets the first line of the command's prompt in that place. To write the text deliberately, the author sets an optional string in the command file's YAML frontmatter, the field named `description`.

```yaml
description: Deploy to staging environment
```